A company that knows it is ahead of competitors in AI adoption velocity or return on investment per use case can validate its strategy and see which areas need acceleration, Anthropic says. Industry groups, analyst reports and peer networks are the routes to learning where its AI maturity ranks in the market. Anthropic's Enterprise AI Transformation Guide gives this advice under the heading "Benchmark against industry standards."